**Reading a retrieval evaluation: Level 3 of the Claude Cookbook RAG guide**

The Claude Cookbook guide "Retrieval augmented generation" (published July 2, 2024) builds a RAG system in Python and measures retrieval separately from final answers. Its Level 3 pipeline combines summary indexing with re-ranking, a step in which Claude picks the best documents from an initially retrieved pool.

Three averages describe retrieval quality. Precision is the share of retrieved documents that are relevant, recall is the share of relevant documents that were retrieved, and Mean Reciprocal Rank (MRR) reflects how high the first relevant document ranks. The evaluation prints all three as running averages after every 10 items:

```
Processed 60/100 items. Current Avg Precision: 0.4444, Avg Recall: 0.7194, Avg MRR: 0.8889
```

After all 100 items, the recorded Level 3 run stood at average precision 0.4367, average recall 0.6933 and average MRR 0.8650. That run used Claude 3 Haiku for generation and Claude 3.5 Sonnet as the judge, so a rerun on current models should be expected to give different absolute values.

Between those checkpoints, the log shows the re-ranker's choices. For each question it returned comma-separated document indices, such as `0,3,8`, which were parsed into a list such as `[0, 3, 8]`. It typically kept three documents out of up to 20 candidates, and it returned only `[0]` when the pool held a single document.

The whole retrieval pass took about 1 minute 29 seconds, roughly one question per second. The end-to-end evaluation that followed was far slower, at about 5 to 6.5 seconds per question.